The Zoom plugin's Meeting SDK authorization reference, kept in Anthropic's knowledge-work-plugins repository, lists two prerequisites for generating Zoom Meeting SDK signatures, the JSON Web Tokens that authenticate users joining meetings. The first is a Meeting SDK Key and Secret, obtained from the Zoom Marketplace at marketplace.zoom.us, where sign-in is required. The second is server-side code that generates the signatures.